**What a policy program receives and how it answers**

Sunita has been asked to write the small program that decides Claude Code rules on her studio's workstations. Her first draft expects a `--version` flag and saves its result to a temporary file.

Neither matches how Claude Code calls a `policyHelper`, the executable named in managed settings that computes policy at startup. Claude Code runs the helper with no arguments. It sets `CLAUDE_CODE_VERSION` in the helper's environment, so the program should read the version from that variable. The answer goes to stdout as a JSON envelope, an outer object that holds the settings under `managedSettings`:

```json
{
  "managedSettings": {
    "permissions": { "deny": ["Read(//etc/secrets/**)"] }
  }
}
```

Claude Code caps what it reads from stdout at 1 MiB, and a helper that writes more than that fails the run.